**How to Turn Interaction Data into a Moat Narrative with Claude**

The Scale stage chapter of Anthropic's "The Founder's Playbook: Building an AI-Native Startup" includes an exercise for founders whose products have accumulated user data. It rests on the idea of a data flywheel: each improvement makes the product more useful, which drives more usage, which creates more feedback, which drives more improvement.

1. **Summarize the interaction data.** The summary given to Claude should cover three things: what the company has been collecting, how long it has been collecting it, and what is known about how users engage with the product over time.
2. **Ask for patterns.** Have Claude identify the three highest-signal behavioral patterns in that data.
3. **Ask for a feedback loop.** Claude then designs a loop that turns each of the three patterns into a systematic model improvement.
4. **Draft the moat narrative.** The last request is for help writing a one-page document to inform product marketing.

The playbook specifies what that page should tell: how the data flywheel works, how long it has been spinning, and why a well-resourced competitor starting today couldn't replicate it in under two years.

This exercise addresses one of two defenses that the playbook distinguishes. Compounding data network effects, the subject of the narrative, make a product harder for a rival to replicate. Making a product harder for customers to leave is a different matter, which the guide attributes to user workflow lock-in and treats with a separate exercise.